Generated API clients fill a folder in Aiko's mobile app repository, and every pull request that regenerates them draws review comments nobody acts on. She has been dismissing them by hand, along with a long tail of style nits.

Code Review can be told to stop through the root `REVIEW.md`. When a review reads that file from a protected default branch, it honors three kinds of instruction in it: lowering a finding's severity, excluding paths, files, or classes of issue, and capping nit comments. Aiko writes:

```markdown
# Review instructions

Don't report findings under `src/generated/`.
Report at most five Nits per review.
Treat variable naming issues as Nits.
```

She merges the file into her default branch and confirms that the branch is protected. The merge matters because Code Review never reads `REVIEW.md` from a pull request's own changes.